A restructuring adviser cannot decide between a one-page company summary and a four-page version, and he asks how many graphs each would contain. The fsi-strip-profile skill, from the investment-banking plugin in Anthropic's anthropics/financial-services repository, treats the two cases differently, and it has Claude ask which length the user wants before researching.

For multi-slide profiles, Claude is told to include 2-3 actual charts made with PptxGenJS, the tool that builds the slides. Placeholder divs and static images are never acceptable substitutes. For single-slide profiles, the skill says to use tables for financials because they are more space-efficient. A chart may appear there only if it replaces the table, not in addition to it. His four-page version would carry two or three charts, while the one-pager would normally show its financials in a table.